Every time Marcus refreshes the internal dashboard he built for his operations team, it shows exactly 20 jobs, even on days when he is sure that the environment holds far more. He suspects a bug in his table component.

The number comes from the Claude API. The beta List Work Items endpoint, `GET /v1/environments/{environment_id}/work`, has an optional query parameter, `limit`, which sets the maximum number of work items to return. Its default is 20, and it accepts values from a minimum of 1 to a maximum of 1000. Marcus never sent it, so he got the default. Asking for up to 200 items looks like this:

```bash
curl "https://api.anthropic.com/v1/environments/$ENVIRONMENT_ID/work?limit=200" \
    -H 'anthropic-version: 2026-10-21' \
    -H 'anthropic-beta: managed-agents-2026-04-01' \
    -H "Authorization: Bearer $ENVIRONMENT_KEY"
```

The token is the environment key; a Claude API key is rejected. For items beyond the limit, he passes the response's `next_page` cursor as the `page` parameter.